**Q: Which rule wins when Claude shrinks a big picture, the pixel cap or the token cap?**

Both must be met. Claude resizes an oversized image to the largest size that keeps the aspect ratio and fits under the long-edge limit and the visual-token limit, where tokens are `ceil(width / 28) * ceil(height / 28)`. The limits are 2576 px and 4784 tokens on Claude 4.7 and later models, and 1568 px and 1568 tokens on all others.

For most photos and screenshots the token limit is the one that decides. That is why scaling the long side to the edge limit gives the wrong answer, and the size has to be computed against both. With a 1920x1080 screenshot on a standard-tier model, scaling to the edge gives 1568x882, which costs 1792 tokens. Claude's actual size is 1456x819.